Blocking the user interface (UI) is something an Android app built on Zoom's Meeting SDK should avoid, and the thread behavior of the SDK's callbacks should be handled as asynchronous. These two instructions together make up the last of three guardrails in the Android Join/Start Pattern, which belongs to the Zoom plugin for Claude in the anthropics/knowledge-work-plugins GitHub repository.